**Q: I'm new to the Claude Tag API, and my cleanup script got a 503 while removing a Slack channel. Did the removal go through partway? I'm nervous about running it again.**

Send the request again. In the Claude Tag API (beta, for Claude Enterprise organizations only), removing a channel usually needs Claude to be off in it. When the API can't read the settings that it needs to check whether Claude is on, it returns `503` and removes nothing.

Handle this result separately from the `400` results in your script. A `503` calls for a retry, while a `400` with `slack_channel_enabled` calls for turning Claude off on the channel itself first.